An administrator at a video-editing startup wants to try the company's own encryption key on Claude Platform. The default workspace looks like the quickest place to begin because it already exists. Several colleagues, however, send requests without ever picking a workspace, and the organization is on legacy zero data retention (Legacy ZDR), under which Anthropic doesn't store prompts or responses.

The choice affects those colleagues. In a Legacy ZDR organization on Claude Platform, attaching a customer-managed encryption key (CMEK) to the default workspace means retention can't be turned off there, even for requests from people who didn't choose a workspace.

If the administrator wants the default workspace to stay on Legacy ZDR, she can switch a different workspace to Standard data retention (30 days) and attach the key to that one. The organization's other workspaces keep Legacy ZDR.